The pattern `anthropic-efs-<role_digest>-*` marks the only `anthropic-efs-*` IAM roles that may reach a customer-held Enterprise Frontier Safeguards (EFS) S3 bucket. `role_digest` is 20 characters made from `organization_id`, `user_profile_id` and `bucket_name`. A matching role must also be in the bucket's own AWS account and have no path. `OnlyThisStacksAnthropicRoles` denies `s3:*` under this condition:

```hcl
ArnLike    = { "aws:PrincipalArn" = "arn:${local.partition}:iam::*:role/anthropic-efs-*" }
ArnNotLike = { "aws:PrincipalArn" = "arn:${local.partition}:iam::${local.account_id}:role/anthropic-efs-${local.role_digest}-*" }
```

`NoAnthropicRoleUnderAPath` denies the pathed ones. Keep `anthropic-efs-` out of the name and path of your own roles that need the bucket, such as the Terraform role.